`system_rerendered`, `tool_set_changed` and `tool_schema_changed` are prefix-break patterns that a model switch can trigger on the Claude API when a re-rendered system prompt or tool list persists past the switch. Examples are a fallback banner that stays in `system` and a prompt that depends on which model answered last. The new text reaches Claude Fable 5.1 alongside thinking blocks minted under the old text, and the break shows on the first Fable 5.1 turn afterward. On a downgrade, the older model's turn in between reports only the model drop.